The flashcard generator of a language-learning app requests its token from `/oauth2/v1/token` on the company's Okta domain. Its developer wonders whether that token can be traded for access to the Claude API.

It cannot. A token endpoint of `/oauth2/v1/token`, with no authorization server ID in the path, belongs to the Okta org authorization server. Okta publishes no signing keys for tokens issued directly by that server, so an external party such as Anthropic has no way to validate them.

Workload Identity Federation, the Claude Platform feature that exchanges an identity provider's signed token for a short-lived access token, requires an Okta custom authorization server. Okta's `default` server counts as one. The developer should request the token from a server whose issuer URL looks like `https://<your-domain>.okta.com/oauth2/<auth-server-id>`, or ends in `/oauth2/default`, calling its `/v1/token` endpoint.